**Are MCP tunnels in Claude Enterprise free of caps and expiry?**

*I've been treating ours as set-and-forget. It's running, OAuth sign-in works, and I told my manager that there's nothing with a lifetime or a ceiling to track.*

That needs correcting. MCP tunnels in Claude Enterprise have limits, and those include credential lifetimes and maximums. Take the exact figures from the Limits and credentials reference for Claude Enterprise MCP tunnels and plan around them.

Keeping members connected after OAuth sign-in involves a connector setting of its own. With **Tunnel OAuth configuration**, include `offline_access` in **Requested scopes** if the authorization server's metadata lists it, so that members stay connected. Decide that up front, because the values are fixed after the Owner adds the connector.